To feel fast, an expense-report app starts its agent's run as soon as the page loads. The plan is to attach the employee's stored logins and a spending ceiling a few seconds later, once the sign-in step finishes.

Claude Managed Agents (beta) does not permit that order, because both settings are decided at CreateSession (`POST /v1/sessions`):

- `vault_ids`, the IDs of the vaults that hold credentials, is create-only. UpdateSession (`POST /v1/sessions/{session_id}`) rejects it.
- `budget`, the session's spending cap, can never be added after creation. Its amount is in cents, so "500" is $5.

The app should delay the create call until sign-in completes and pass both settings then, through `client.beta.sessions.create` in Python or TypeScript. A session that was created with a budget keeps some flexibility: UpdateSession can later change the cap, to a value above the consumed list cost, or remove it for good.